An extra message sometimes appears in a chat before Claude uses a connected service. That message comes from Claude looking for the right tool first, a step that costs one interaction and keeps a conversation with many connected tools from reaching its length limits. The behavior comes from the On demand mode of the Tool access setting, which controls connector loading in Claude, Cowork, Claude Desktop, and Claude Mobile.